**After a worker restart, should I fetch the Managed Agents session history first and then reopen the stream, or the other way around?**

Stream first, history second. To reattach to an existing Claude Managed Agents session (beta) without missing events:

1. Open a new stream.
2. List the session's full event history and put those event IDs into a "seen" set.
3. Tail the live stream, skipping events that the history list already returned.

A stream delivers only events emitted after it opens, so listing first could leave a gap between the two calls. One more step applies if the session uses async tools: answer the calls in the history that are still waiting for your answer.